Some MCP servers notify clients when their event types change, and others do not. Under SEP-3415 (2026-10-05, status Final), a server that offers events without such notifications can advertise an empty settings object:

```jsonc
"extensions": { "io.modelcontextprotocol/events": {} }
```

A server that does send `notifications/events/list_changed` says so with the only setting the Events extension gives servers, the optional boolean `listChanged`. When omitted, its value is `false`. The extension targets Model Context Protocol revision `2026-07-28` and later.